The “Account limit reached” message applies to the cloud you selected in Claude Platform's Verification Portal: your organization already holds as many linked accounts there as it can. If you chose AWS, for example, it has the maximum number of AWS accounts. To link more, contact your account team or Anthropic support.